Tools, in the context of Claude, are the mechanism that lets the model access information from the outside world. A tool acts as a bridge between Claude and an external data source, such as a weather API that a developer's server can call. In the pattern taught for Claude with Amazon Bedrock, Claude asks for the data it needs, the server fetches it, and Claude answers with that data in hand. This addresses one of Claude's key limitations: by default it can draw only on the information it was trained on.